Tomás maintains inbox automation for a recruiting agency. His script asks a model a question, then picks the answer out of free text with regular expressions. He wants an object with known fields and a say in which model handles the question.

In the Claude Agent SDK email-agent demo (anthropics/claude-agent-sdk-demos), TypeScript listeners respond to email events and receive a `ListenerContext`. Its `callAgent` method spawns a Claude subagent:

```typescript
callAgent<T>(options: {
  prompt: string
  schema: JSONSchema
  model?: "opus" | "sonnet" | "haiku"
}): Promise<T>
```

`prompt` is the question as a string, and `schema` is a JSONSchema describing the answer. `model` is optional and accepts `"opus"`, `"sonnet"` or `"haiku"`. The call returns `Promise<T>`, so Tomás awaits it and reads fields from the schema-validated result. The demo's finance example marks its use of this method as "when callAgent is implemented".